**Compaction requests need a preserved-thinking model every time**

A compaction request is the Claude API call (beta, `compact-2026-09-04`) that summarizes earlier messages into a block. If turns after that block carry thinking that should stay valid, the request has to run on a model with preserved thinking, such as `claude-opus-5-6`. The requirement reaches back through the conversation's history: it covers each compaction since the thinking block was produced, so getting only the most recent one right isn't enough. Routing all compaction requests to the conversation's own model is one way to satisfy it.